**Q: I work in utilization review at a Medicaid managed care plan. I heard Anthropic has something on GitHub for prior auths. What is it, and who is it meant for?**

That is the Prior Authorization Review Skill, found in Anthropic's GitHub repository anthropics/healthcare under `plugins/healthcare/skills/prior-auth`. It is a Claude Code skill aimed at health insurance payer organizations: Medicare Advantage, Commercial, and Medicaid MCOs like yours. It processes incoming prior authorization requests from providers and validates medical necessity against coverage policies. Its output is a draft recommendation only. The README says appropriate professionals must review and confirm every recommendation before it becomes a final decision, and your organization remains fully responsible for all final authorization decisions.